**Beta deployments in Go can be archived but have no Delete method**

Someone looking to delete a deployment through the Anthropic Go SDK will find that `client.Beta.Deployments` offers no `Delete`. What the beta service does provide is archiving, done with a POST to /v1/deployments/{deployment_id}/archive. The response is the deployment object, `*anthropic.BetaManagedAgentsDeployment`. Go code reaches that endpoint by calling `client.Beta.Deployments.Archive` with the deployment's ID and the archive params.

```go
client.Beta.Deployments.Archive(ctx context.Context, deploymentID string, body anthropic.BetaDeploymentArchiveParams) (*anthropic.BetaManagedAgentsDeployment, error)
```